**Run directly on this Mac** makes Claude Science run code in a sandbox on an Apple silicon Mac instead of the default virtual machine, with less protection for your files. To turn it on, open a chat that uses your Mac, select **Compute**, select your Mac, and turn on the switch. It applies to all your Claude Science chats on that Mac. You need Claude desktop app version 19.9903 or later. On Team and Enterprise plans, you need version 19.28495 or later, and an Owner must allow it.